For a cost estimate of Claude on a partner-operated cloud, where the provider sends the invoice, take the numbers from that provider's site. A project on Claude Models on Google Cloud (Google managed) should use Google's list, found at cloud.google.com/vertex-ai/generative-ai/pricing#claude-models. When the project calls Claude through Amazon Bedrock, the official figures come from AWS and are posted at aws.amazon.com/bedrock/pricing/.